A developer might know a customer's work email and want the Linked billing approval page (beta, Claude API) to open under that account. The app has no way to pick it. At `auth.claude.com`, the account already signed in to the browser is the one used, and only its Claude organizations are offered for linking. Adding `login_hint` or `prompt=select_account`, two OpenID Connect parameters, leaves the account unchanged.